**Choosing the spoken and translation languages for Zoom captions**

Selecting the language being spoken, or the language to translate into, is done by handing a language object to the Zoom Video SDK's live transcription helper. That object is an `ILiveTranscriptionLanguage*`, and `getLTTLanguageName()` reads its name. The Windows example in the partner-built Zoom plugin (Anthropic's knowledge-work-plugins repository) sets the translation target this way:

```cpp
if (!m_helper || !language) return false;

ZoomVideoSDKErrors err = m_helper->setTranslationLanguage(language);
```

For the spoken language, the counterpart call is `setSpokenLanguage(language)`.